**A tour of the `enterprise-devops` directory tree**

`enterprise-devops` is the invented Claude Code plugin that serves as the advanced example in the plugin-structure skill of plugin-dev, a plugin in Anthropic's claude-plugins-official repository. Its layout uses multi-level organization, with each kind of component subdivided by its own logic.

**`commands/`** is grouped by function. The subdirectories `ci/`, `monitoring/` and `admin/` hold the CI, monitoring and admin commands.

**`agents/`** is separated by role. `orchestration/` sits beside `specialized/`.

**`skills/`** carries rich resources. A skill such as `kubernetes-ops/` has references, examples and scripts next to its `SKILL.md`.

**`hooks/`** contains `hooks.json` and a `scripts/` folder divided into `security/`, `quality/` and `workflow/`. Command hooks, which run shell scripts on events, reach these files portably through `${CLAUDE_PLUGIN_ROOT}`:

```json
"command": "bash ${CLAUDE_PLUGIN_ROOT}/hooks/scripts/security/scan-secrets.sh"
```

**`servers/`** houses the three custom MCP servers. `kubernetes-mcp/` is for cluster operations, `terraform-mcp/` for infrastructure provisioning and `github-actions-mcp/` for CI/CD automation.

**`lib/`** is the home of reusable code, in three parts. `core/` provides common utilities for logging, config and auth. `integrations/` connects to external services, with Datadog supplying metrics, PagerDuty alerts and Slack notifications. `utils/` has helper functions for retry and validation.

**`config/`** stores environment-specific configuration. `environments/` keeps per-environment settings in `production.json`, `staging.json` and `development.json`, and `templates/` keeps the reusable deployment templates `deployment.yaml` and `service.yaml`.